**Decision guide: when rendering goes wrong on the Word path**

The `k12-lesson-plan-creation` skill (GitHub repository anthropics/k12-teacher-skills) has a Word path, on which lesson materials are rendered as editable Word files from a data file named `lesson.json` into an output directory, `$OUTPUT_DIR`. The render command is:

```bash
bash scripts/render_all.sh lesson.json "$OUTPUT_DIR"
```

The skill gives Claude a response for each outcome.

**Did the script report an error?** Then the fix belongs in `lesson.json`. According to the skill, the cause is almost always malformed JSON. Claude corrects the file and runs the command again.

**Did the script finish?** Claude still checks the result by listing `$OUTPUT_DIR`. Every document should show both a `.docx` and an `.html`.

- If both files are present for each document and neither is tiny, the check passes.
- If a `.docx` or an `.html` is absent, Claude reruns the script.
- If one of the files exists but is tiny, the response is the same rerun.

**Would reading the renderer's code help?** The skill rules that option out. Its instruction in `rendering/docx.md` is: "Do not open, cat, head, or grep the renderer scripts". The ban covers everything in `scripts/`, and the reason given is that the scripts' behavior is fully specified in `rendering/docx.md` itself. Executing `render_all.sh` is part of the procedure, while inspecting its contents is excluded.